Large organizations whose Claude spend might pass several million dollars should keep binary floating-point parsing away from the currency values of the Claude Enterprise Analytics API and use a decimal type. Those values come as text and count cents, so reaching dollars requires dividing by 100:

```python
from decimal import Decimal

cents = Decimal("41280.000000")
print(cents / 100)  # $412.80 USD
```

The Python example parses one of the API's amount fields, which are returned as decimal strings.